Version v2.1.333 of Claude Code is the earliest that lets tracing be on together with Code Mode. A lower threshold, v2.1.329, covers two other telemetry settings: having OpenTelemetry events and metrics enabled, or having feature-flag fetching disabled. Both numbers sit above the base requirement of v2.1.323 for Code Mode, an experimental feature in which Claude writes JavaScript that makes several tool calls in one step.